Copywriters at a publishing house complain that Claude Desktop asks them to sign in again roughly every hour. The trouble began after Olu, their administrator, typed a custom list of scopes into the configuration for the company's LLM gateway.

The missing piece is the `offline_access` scope. Claude Desktop's gateway single sign-on refreshes tokens silently only when the authorization request includes it. With `scopes` left unset, the default `openid profile email offline_access` covers it. With `bearerTokenType: "id_token"`, which is the default, and `scopes` set explicitly, Claude Desktop doesn't add `offline_access`. Users are then prompted each time the ID token expires, commonly after about one hour.

Olu has two fixes. He can add `offline_access` to his `scopes` value in `inferenceGatewayOidc`, or remove `scopes` if the defaults are enough.